**Can the same tool be async on one call and ordinary on the next?**

*Some of my builds hit a cache and return in seconds, others take minutes. Messages API, custom tool.*

Yes, since being async is a property of each call. A call is an async call when its first result, the `tool_result` block in the `user` message right after the call, has `status: "running"`. From then on it is running until a final result, meaning a block without that status, appears in `messages`.

Answer cached builds with an ordinary result, which is simpler because sending a result later usually costs another request and response. Answer slow builds with a running result. Declare the wait tool in `tools`, and use Claude Opus 4.8 or a newer model. Async tools need no beta header of their own.